**I was planning to ship the VNC driver from Anthropic's Computer Toolset Quickstart as is. It's meant for production use, isn't it?**

No. The README in anthropics/claude-quickstarts states that the driver shows the interface and is not production code. The driver is the part that executes the model's desktop actions, and the example one is `vnc_computer.py` in Python and `vnc-computer.ts` in TypeScript. It is a subclass of the Anthropic SDK's abstract computer toolset and runs to a few hundred lines. It controls a single desktop over VNC by speaking raw RFB, the protocol VNC uses, and it implements ten of the tools in `computer_toolset_20260801`.